# How to add `web_search_20250305` to a Claude Messages API request

These steps configure the `web_search_20250305` web search tool for a trip-planning assistant that calls `POST /v1/messages`.

1. **Declare the tool.** Add an object to the `tools` array with `type` set to `"web_search_20250305"` and `name` set to `"web_search"`. Everything else is optional: `allowed_callers`, `allowed_domains`, `blocked_domains`, `cache_control`, `defer_loading`, `max_uses`, `strict` and `user_location`.

2. **Cap the number of searches.** Set `max_uses` to the most times the tool may be used within the API request. The smallest permitted value is 1.

3. **Pick one kind of domain filter, if any.** Use `allowed_domains` when results should come only from the domains you list. Use `blocked_domains` when the listed domains should never show up in results. Both are arrays of strings, and this tool does not allow the two together.

4. **Describe where the user is.** The `user_location` object helps provide more relevant search results. Give it `type: "approximate"`, then any of `city`, `region`, `timezone` and `country`. The first three each take 1 to 255 characters, and `timezone` is an IANA timezone. The `country` value is a two-letter ISO country code, exactly 2 characters long.

The finished entry looks like this:

```json
{
  "type": "web_search_20250305",
  "name": "web_search",
  "max_uses": 4,
  "blocked_domains": ["example.net"],
  "user_location": {
    "type": "approximate",
    "city": "Lyon",
    "region": "Auvergne-Rhône-Alpes",
    "country": "FR",
    "timezone": "Europe/Paris"
  }
}
```

This request can search up to four times, and `example.net` never appears in its results.